**Which URL users paste into Claude**

For an MCP (Model Context Protocol) server hosted on Cloudflare Workers, the address that users paste into Claude has the form `https://my-mcp-server.<account>.workers.dev/mcp`, with `my-mcp-server` as the sample project name. Anthropic's `build-mcp-server` skill notes that this live URL is printed on publishing, by this command:

```bash
npx wrangler deploy
```

The local address is `http://localhost:8787/mcp`, and it comes from running `npx wrangler dev`.